A bank's integration lead has three notes on her whiteboard about Model Context Protocol (MCP) tools: how to mark a tool as sensitive, how to watch calls as they happen, and how to know where a server came from before admitting it. She is unsure who works on each.

The MCP Financial Services Interest Group (FSIG) relates to a different group for each note. Trust and sensitivity annotations, which are directly relevant to financial tool exposure, involve the Tool Annotations IG (Interest Group), and FSIG provides requirements to it as input. Use cases involving the observation of tool calls are what FSIG brings to the Interceptors WG (Working Group). Server provenance and publishing metadata are Registry WG topics that intersect with financial supply-chain and admission concerns. She can raise all three in FSIG, which connects problems and participants to the responsible Working Groups.